`inputNeededNotifEnabled` is the Claude Code setting that gets you a push notification when Claude is waiting on you. `isolatePeerMachines` makes Claude Code ask you before Claude messages one of your sessions on another machine. The two keys share a scope of any settings file, which includes `~/.claude/settings.json` (user), `.claude/settings.json` (project), `.claude/settings.local.json` (local), and managed settings deployed by an organization.